Special purpose vehicles (SPVs) are not permitted to acquire Anthropic stock. If shares are transferred to an SPV, that transfer is void under the transfer restrictions in Anthropic's bylaws. The ban also reaches fundraising: offers to invest in Anthropic's financing rounds through an SPV are prohibited, whether the round in question has already happened or is still in the future.